**Which other skills does the Zoom plugin's `rivet-sdk` skill link up with, and is there a quick checklist for when things break?**

The `rivet-sdk` skill in the partner-built Zoom plugin for Claude chains to four skills. It uses `oauth` for OAuth architecture and grant selection, and `rest-api` for API endpoint semantics and request payload details. Team Chat app cards, command and bot UX belong to `team-chat`, while `video-sdk` covers Video SDK API-specific behavior and BYOS context. For troubleshooting a Zoom Rivet server, the skill has its own `RUNBOOK.md`, described as a 5-minute preflight and debugging checklist.